**Can a skill be a single file like my memory store?**

*I have `memory_stores/notes.yaml` working with `ant apply`, so I was going to write `skills/pr-summary.yaml` next to it.*

Skills have a different shape. In a repo synced by the Anthropic CLI's `ant apply` (2.18.0 or later), a Managed Agents memory store is one file, but a skill is a directory with `SKILL.md` at its root:

```
skills/pr-summary/SKILL.md
memory_stores/notes.yaml
```

Create the folder `skills/pr-summary/` and put `SKILL.md` directly inside it. An agent file then refers to the skill by the directory's path, relative to the agent file: `skills: [../skills/pr-summary]`. Your memory store file can stay exactly as it is.